**Q: Total beginner here. I have an Anthropic API key and a terminal. What's the simplest command to see my dreams?**

Put your key in the `ANTHROPIC_API_KEY` environment variable and call the Claude API's beta List Dreams endpoint with curl:

```bash
curl https://api.anthropic.com/v1/dreams \
    -H 'anthropic-version: 2026-10-21' \
    -H 'anthropic-beta: dreaming-2026-04-21' \
    -H "Authorization: Bearer $ANTHROPIC_API_KEY"
```

The key travels as a bearer token in the `Authorization` header, while the other two headers give the API version and the dreaming beta value. With no query parameters, you get the first page: up to 20 non-archived dreams from the workspace, newest first.